**What goes in the Claude API header that identifies a workspace? Its name, or some kind of ID?**

It takes an ID. The header is `anthropic-workspace-id`, and its value is a workspace ID that starts with the prefix `wrkspc_`. In cURL, with your own ID in place of the dots, the line looks like this:

```bash
-H "anthropic-workspace-id: wrkspc_..."
```

Whether you need it depends on your API key. The Claude API requires this header when the key in `x-api-key` is scoped to the whole organization. Admin API requests are the exception: they refuse `anthropic-workspace-id`, so leave it off those calls even when the key is organization-scoped.